`ant` stands in for the pairing of `curl` and `jq` when a shell talks to the Claude API. On the request side, this Anthropic CLI builds the body from typed flags or from YAML supplied on stdin, so nobody writes JSON by hand. On the response side, its `--transform` flag takes a path in GJSON syntax and extracts the fields that the path selects, which removes the need to pipe output through `jq`.